**Q: Any gotchas when overriding OpenTelemetry settings on an existing Anthropic Python client? I'm about to write a small wrapper around `with_options`.**

Watch for one in particular: `with_options(open_telemetry=...)` does not merge. The method hands back a copy of the client, and whatever you pass becomes the complete `open_telemetry` option on that copy. If the original was created with a `tracer_provider` and a `traces` entry, a dict containing only `conversation_id` carries neither of them over.

Have your wrapper build the new value from `client.open_telemetry`:

```python
def tagged(client, conversation_id):
    return client.with_options(
        open_telemetry={**client.open_telemetry, "conversation_id": conversation_id}
    )
```

Then `tagged(client, "conv_42").messages.create(...)` runs with the client's existing tracing settings plus the conversation ID.